**Q: Honestly, why bother giving detailed answers in the legal-clinic setup? Can't my students just adjust things as they go?**

The answers reach every later command. In the legal-clinic plugin from Anthropic's claude-for-legal repository, `/ramp` (student onboarding), `/client-intake`, `/draft`, `/client-letter` and `/status` all read the configuration written by the cold-start-interview skill, the supervising attorney's setup interview. The skill's stated rationale is that a generic configuration gives students generic output: a default supervision model, default filing conventions and a generic client-letter tone. The first week of a semester is then spent correcting what the tool assumed about the clinic. In the skill's words, "The more specific the answers, the less a new student has to unlearn."